On a fresh laptop, a developer at a furniture rental company wants to try Anthropic's guide to building a customer support chatbot on Claude Platform. She has not yet installed anything and wants to know what must be in place before writing the first line of Python.

The customer support agent guide has two prerequisites. One is a Claude API key, stored in the environment variable named `ANTHROPIC_API_KEY`. The other is Python 3.10 or later, so an older interpreter needs upgrading first. Three packages are required, and a single command installs them:

```bash
pip install anthropic streamlit python-dotenv
```

With the key set, the Python version confirmed, and `anthropic`, `streamlit` and `python-dotenv` installed, she is ready to follow the guide's car insurance example and adapt it to rental questions.